Tracing an unmatched tag value back to people takes one more request to the beta Usage and Cost Analytics API on Claude Platform. Such usage is listed with a `tags.claude_apps` value beginning `anthropic:unknown`, because a member's Claude app sent a chat or session tag value that the tag doesn't define. Copy the text from that row and use it as the filter. Then drop the tag from the grouping and group by `actor` instead, which identifies the people who can supply the correct value.